**Q: I've got a dozen things moving revenue this quarter. How should I arrange them in a waterfall chart?**

Cut them down first. The variance-analysis skill in Anthropic's finance plugin sets a maximum of 5-8 drivers, with smaller items aggregated into "Other." Order the drivers from largest positive to largest negative, or in a logical business sequence.

The skill's other best practices cover accuracy and presentation. Verify that the waterfall reconciles, so that start + drivers = end. In visual charts, color favorable drivers green and unfavorable ones red. Label every bar with both its amount and a brief description, and include a "Total Variance" summary bar.